A journalism school instructor is building a small exercise site where students analyze chatbot answers collected from the Claude apps. To annotate the samples fairly, he wants to know which standing instructions the model was working under. His workaround has been to coax the chatbot into describing them and paste whatever it says into his notes.

He doesn't need to guess. Those standing instructions are called a system prompt, and Anthropic publishes the one that Claude Sonnet 5.6 uses on claude.ai and the Claude apps. It appears in the system prompts release notes at https://platform.claude.com/docs/en/release-notes/system-prompts/claude-sonnet-5-6.

The page is specific to Claude Sonnet 5.6 and to those surfaces, claude.ai and the Claude apps. For samples that students gathered there with Claude Sonnet 5.6, the instructor can link the published text beside each answer.